**Why to keep a full local history**

A successful response from the Claude Messages API does not tell you whether the turn was saved on the server for the next request. Code that discards old messages after sending them could therefore be left with nothing to resend when a continue request fails with `thread_not_found`. Anyone using message threads (beta, the `thread` field) should retain both user messages and Claude's replies, and write the replay logic, a new create request with the whole history, at the outset.